Global is the sole endpoint type for the Messages API of Claude in Amazon Bedrock in ten regions: `af-south-1` (Cape Town), `ap-northeast-2` (Seoul), `ap-south-1` (Mumbai), `ap-south-2` (Hyderabad), `ap-southeast-1` (Singapore), `ap-southeast-3` (Jakarta), `ca-west-1` (Calgary), `il-central-1` (Tel Aviv), `me-central-1` (UAE), and `sa-east-1` (São Paulo). The global type means dynamic routing across all available regions.